**Q: Who decides when a page gets fetched, me or Claude? And what happens next?**

Once the web fetch tool is in your Claude API request, the decision is Claude's, and the work runs in four steps:

1. Claude determines from the prompt and the available URLs that content should be fetched.
2. The API retrieves the full text content from that URL.
3. When the URL is a PDF, the API returns the content as base64-encoded data and processes it like a PDF document that you had attached directly.
4. Claude analyzes the fetched content and responds, with citations as an option.

Your influence is through the prompt and the URLs that you make available. The retrieval itself is done by the API during the request, because web fetch is a server tool.